**If Claude Code's sec-default mod can't read the organization's policy, I assume it just lets things through?**

It does the opposite. The sec-default mod, Claude Code's security default for organizations, takes a subject's provenance from the event's pinned `e.provider` and reads policy through this call:

```
$.settings.read({ source: "policy" })
```

One read serves a burst of tool calls. Both the provenance and the policy read fail closed, so an unreadable policy counts as a policy in force. To trace the behaviour in the code, start at `hooks/register.ts`, which is the module; `hooks/policy/` reads the managed settings that the mod decides by.